**Q: I've spent years keeping our deal records clean. I've heard grow-pipeline won't change deal stages or delete anything by itself. Can you confirm?**

Confirmed. The CRM gate in `grow-pipeline`, a skill in Anthropic's Small Business plugin, applies at Step 4, where `crm-autopilot` logs outreach to your customer records. It sets four rules:

- CRM writes must be approved.
- Contact creation is announced before it happens.
- Deal stage and amount are proposed, never written.
- Nothing is ever deleted.

So Claude is instructed to suggest a stage or an amount for a deal without entering it. The skill's approval gates also say that no deal is created unprompted.